Whether a team's content is used to train Claude is a question Anthropic addressed on January 28, 2026 with this sentence: "Your data stays private—we don't train Claude on your content by default." The claim is Anthropic's own, and it carries the condition "by default." It was addressed to customers of the Claude Team plan in the announcement of that plan's lower prices.